**API mark or fresh match?**

Two different remedies exist when the Claude Console won't take an Enterprise Frontier Safeguards (EFS) eligibility list match. Redo the match with the newest list first if the version you used is the only thing you can't find. Mark the customer through the API if the whole control is gone, because the Console then has no way to record the match. Both symptoms concern the control labeled **Eligibility list version**.